The comps-analysis skill (market-researcher plugin, anthropics/financial-services) names three data quality red flags to watch for when building a comparable company analysis. The first is inconsistent time periods, such as mixing quarterly and annual figures. The second is missing data that comes with no explanation. The third is a significant difference between data sources, defined as more than 10% variance.